`organization_id` on an Activity object in the Claude Compliance API Activity Feed is a string or null. Normally it names the organization where the activity occurred. It is `null` for events not tied to an organization, such as activities that belong to a member's account. On a copy of an activity, which the feed records for a linked organization, it names the organization that received the copy. `organization_uuid` follows identical scoping and expresses the value as a UUID.